An appliance support chatbot sends the same long repair manual to Claude Opus 4.5 with every customer question, and the developer wants to stop paying the full $5 per million input tokens for repeated text. Prompt caching fits: content is written to a cache and later read back at a lower rate.

Claude Opus 4.5 has three caching prices. A 5-minute cache write costs $6.25 per million tokens, and a 1-hour cache write costs $10 per million tokens. A cache read costs $0.50 per million tokens, which is 10% of this model's base input price. For a 100,000-token manual, that means $0.625 or $1 to write and $0.05 to read, against $0.50 uncached. The read percentage differs by model, so these figures need redoing after a move to Claude Opus 5.6.